A tech lead at an online furniture retailer wants Claude to respond to production problems unattended. His team reverts bad releases by hand, and nothing yet limits what an agent could do. He asks what must exist first.

For the monitoring loop in Stage 6: Maintain, Claude Academy's AI-native SDLC playbook lists four prerequisites. The first is intent.md, the written statement of a problem and proposed outcome, which gives the loop a structured output to restart from. The second is Claude-accelerated PR reviews. The third is hooks, serving as an action boundary. The fourth is a rollback path for CI/CD, which the highest autonomy tier invokes. At that tier, a reading more than three standard deviations above the mean lets Claude open a PR into the review gate or trigger a pre-approved runbook, so his manual reverts need to become a rollback path first.